An engineering manager setting up AI-assisted development for her team asks whether one model should do everything or whether the thinking and the doing can be split. Anthropic's case study on Doppel, the phishing and social engineering defense company, describes one working arrangement. Doppel's engineers code with agents daily, and many of them divide the work by stage: Claude Fable handles planning and Claude Opus handles execution. The engineers also use Claude for code review and for code security. On the product side, some of Doppel's own agents, though not all, are built on the Claude Agent SDK. For the manager, the example covers four engineering uses (planning, execution, review and security) along with the toolkit behind some of Doppel's agents.